Several teams at a game studio share one Claude organization, where an administrator has already limited which sites the web tools may use. The team behind a lore-checking assistant sets its own site list in code, adds a fan wiki, and finds the request refused.

On the Claude API, a request's domain filter is combined with the organization-level restrictions configured in the Claude Console. Where the organization has an allowed list, the request's `allowed_domains` has to be a subset of it, and any entry outside that list produces a validation error. Where the request allows a domain that the organization blocks, the API returns a `400` error naming the entries in conflict.

```json
{"type": "web_search_20250305", "name": "web_search", "allowed_domains": ["example.com"]}
```

This passes only if the organization permits `example.com`. The team can drop the wiki or have the Console settings changed.